**`node-cron` in Zoom's zoom-erp-chatbot-sample**

`node-cron` drives the scheduled alerts pattern of zoom-erp-chatbot-sample, Zoom's Team Chat sample for Enterprise Resource Planning (ERP) integration. The job runs daily at 9 AM, gets the report from `getERPReport()` and posts it with `sendChatbotMessage`. The message is headed "Daily ERP Report" and contains a `fields` block plus an `actions` block with one button. The Zoom plugin's Team Chat samples reference shows the code:

```javascript
const cron = require('node-cron');

// Daily report at 9 AM
cron.schedule('0 9 * * *', async () => {
  const report = await getERPReport();
  
  await sendChatbotMessage(channelJid, accountId, {
    head: { "text": "Daily ERP Report" },
    body: [
      { "type": "fields", "items": report.fields },
      {
        "type": "actions",
        "items": [
          { "text": "View Details", "value": "view_report" }
        ]
      }
    ]
  });
});
```